**Q: I'm new to this plugin. Why does a contract review skill read our privacy policy commitments as well as the DPA playbook?**

Because a Data Processing Agreement (DPA) can't contradict what your privacy policy promises. The privacy-legal dpa-review skill in anthropics/claude-for-legal therefore has Claude read two sections of `~/.claude/plugins/config/claude-for-legal/privacy-legal/CLAUDE.md`. One is `## DPA playbook`, against which the agreement is reviewed term by term. The other is `## Privacy policy commitments`. The skill's workflow also includes a privacy policy consistency check, which runs after the term-by-term review and before the memo with redlines is produced.